**Q: Which toggle in the Claude Console re-enables direct browser calls after an organization setting has blocked them? I'm an admin, so I should have access.**

No such toggle exists, because no Claude Console setting overrides this block. Certain organization and workspace settings stop browser requests to the Claude API, and they include legacy zero data retention (Legacy ZDR) and HIPAA readiness.

Sending `anthropic-dangerous-direct-browser-access: true`, the header that the API requires on requests made directly from a browser, doesn't get past them either. The block applies only to requests that include an `Origin` header, which server-side HTTP clients normally don't add. Move the call to your own back end and have it create a new request to the Claude API.